**Drafting a filing memo without repeating the workbook discussion**

Once the reserve workbook has been corrected and signed off, the user doesn't have to restate the formula fixes or the reserve movements in order to start on the filing memo. A short request for the reserve adequacy section and the methodology change disclosure is enough. The reason is that a conversation held in Claude for Excel carries over into Claude for Word, a handoff that Claude Academy's reserve review workflow relies on for its narrative stage.